Reporters in a newsroom's data desk keep asking a colleague small scripting questions, so he decides to build a helper in Python. His first draft packs "you are a coding assistant" and the reporter's question into one user string.

With the Anthropic Python SDK, the two pieces have separate homes in `client.messages.create`. The role text goes in `system`, the system prompt, where it focuses the behavior and tone of Claude Opus 5.6 on the use case. The reporter's question goes in `messages` as an entry with the `user` role. The call also names the model ID `claude-opus-5-6` and sets `max_tokens` to 1024, and the reply is read from `message.content`.

```python
import anthropic

client = anthropic.Anthropic()

message = client.messages.create(
    model="claude-opus-5-6",
    max_tokens=1024,
    system="You are a helpful coding assistant specializing in Python.",
    messages=[
        {"role": "user", "content": "How do I sort a list of dictionaries by key?"}
    ],
)

print(message.content)
```